**One table for local and remote Compliance API sessions: which columns overlap?**

Owner, organization, `product_surface`, and timestamps exist on both sides; the rest differ.

| | Local sessions (users' machines) | Remote sessions (cloud) |
| --- | --- | --- |
| Endpoints | List and retrieve | List |
| Owner | `user.id` and email address | Yes |
| Organization | Yes | Yes |
| `product_surface` | Yes | Yes |
| Time fields | `created_at`, `updated_at` | Timestamps |
| Additional fields | Workspace | Status, `scheduled_task_id` |

Local sessions carry no `status`, so make that column nullable. The `scheduled_task_id` field on a remote session identifies the Cowork task whose run started it.